**Q: What will Claude make me confirm before the ip-legal takedown skill lets a counter-notice go out?**

The counter-notice gate, a warning that the takedown skill in Anthropic's claude-for-legal ip-legal plugin shows before delivery, asks for four confirmations:

1. The material was removed in response to a DMCA §512 notice, not a TOS (terms-of-service) action.
2. You have a good-faith belief the removal was a mistake or misidentification, because the use is licensed, fair use or not actually infringing, or the sender doesn't own the work.
3. You are prepared to be sued in federal court in the claimant's district, with budget, counsel and risk tolerance all set.
4. An attorney has reviewed the counter-notice before it is sent.